**Which models start with 1 million tokens of context**

A Claude Code session gets a 1 million token context window with no extra configuration when it runs Opus 4.7 or later, Sonnet 5 or later, Haiku 5.5, or a Fable model. The default includes sessions that go through Microsoft Foundry, Amazon Bedrock, Google Cloud's Agent Platform, or the Claude apps gateway. Nothing has to be appended to the model name, so the `[1m]` suffix can be left off.